A Zoom Video SDK app for iOS that offers consultations in a branded room, gives participants controls according to their role, and handles reconnects and network transitions with tight UX matches one named scenario in the Zoom plugin for Claude. That partner-built plugin, kept in Anthropic's knowledge-work-plugins GitHub repository, calls this use case "concierge mobile sessions" and places it first among its five iOS high-level scenarios.